By default, Claude Code leaves it to you to refresh the AWS credentials it uses for Amazon Bedrock. To hand over that job, write the refresh command as a shell command line in a user, project, local, or managed settings file. This example signs in through AWS SSO with a profile called `myprofile`, using the string-valued key `awsAuthRefresh`:

```json
{
  "awsAuthRefresh": "aws sso login --profile myprofile"
}
```